A per-command allow list can never override a configured deny entry, and strict mode makes it irrelevant. Both results follow from the sequence in which rules are tried. `network.deniedDomains` is checked first and blocks on a match. `network.allowedDomains` comes second and permits on a match. Next, `network.strictAllowlist` refuses whatever remains. Only then can the list registered for the id presented by the connection grant access. Last, the ask callback makes the call, and with no callback the result is a denial. This is the order of evaluation for a connection in the Anthropic Sandbox Runtime.